Respond to Review Case (`POST /v1/compliance/review/cases/{case_id}/respond`), a beta Claude API endpoint, counts only the first response to a compliance review case, the record of messages that Anthropic flagged and sent to an organization to review. The same request is still safe to send again. If the closed case has a response with the same field values, the API returns 200 and changes nothing. List order is ignored in that comparison, so `["cyber", "fraud"]` and `["fraud", "cyber"]` in `policy_categories` match.